**A 400 error on a message, or a message left waiting**

Three symptoms can appear together in Claude Managed Agents with async tools (beta header `managed-agents-2026-04-01`). The API answers your next message with a 400 error, the new calls that open scripts make fail without producing events, and a message accepted moments earlier is held. That held message stays waiting at least until the budget is raised or removed. This combination is how the primary thread behaves once its turn has stopped at the session's budget.